Priya builds a support console where agents type questions into a shared panel. When a turn failed, she could not tell which question had caused it, so she matched errors to questions by timestamp and sometimes guessed wrong. Her console runs on the Claude Agent SDK for TypeScript, which has a field for this. Version 0.3.246 added an optional `user_message_uuid` to error result messages and to the first assistant message or `stream_event` of each turn, linking a reply or failure to the user message that triggered it. Version 0.3.260 also added it, again optional, to `thinking_tokens` system messages, so thinking progress can be tied to the message that triggered the turn. Priya reads `user_message_uuid` from those messages and handles its absence. Version 0.3.265 later changed the field to be set on the first reply after each change of the message a turn is answering.